**Q: We sync users into Claude with SCIM and we're moving to another identity provider. What do I touch first? I assume something in Claude's admin settings?**

The first action happens outside Claude, in your current identity provider (IdP). Disable its SCIM pushes by stopping Create/Update events on the IdP's side. SCIM is the sync that lets the IdP manage users in your Claude or Claude Console organization automatically, and stopping those events prevents any sync signals from being sent while the migration is under way.

Only afterward do you move to the Claude or Console settings: wait approximately one hour, then set the provisioning mode to "Invite only" on the "Identity and access" page. Organizations that don't use SCIM skip the step of disabling pushes.